New customers of a garden-design tool add its connector in Claude and then have to register by hand. The founder has finished building a shortcut on her server, yet nobody adding the connector sees anything new, and she has been checking the settings of the OAuth app she used during development.

The shortcut is sign-up from your connector, part of Signing in with Claude, which is in beta. It places a dialog box in Claude that offers **Continue with Claude** to people who add the connector. That dialog box stays off for a listing until the developer asks Anthropic to turn it on, so finished server code isn't enough. She is also looking at the wrong app: testing on claude.ai and the review both involve the OAuth app that her live server uses, not her test app.